Hana, an office manager at an architecture studio, is writing a short guide for colleagues on the studio's Claude Team plan. She needs to list the places where Claude can fetch a sign-in number for them while it browses.

Anthropic's Claude changelog entry of December 18, 2026 names three browsers where Claude can find a two-step verification code in a connected app and fill it with the user's OK: the built-in browser in Claude Cowork, Claude in Chrome, and the cloud browser. Hana's guide should list only the first two, because Team and Enterprise plans don't include the cloud browser. Her colleagues can therefore have Claude find a code during a task in the Claude Cowork built-in browser or in Claude in Chrome.